**Is it safe to swap my auth library's token call for my own?**

*We already use an authentication library for other logins. For Sign in with Claude, I planned to override just its token request with a hand-written POST and let the library do everything else. Any catch?*

There is one. If you substitute your own request to `https://auth.claude.com/v1/oauth/token` for the library's token request, the library might skip security checks, so you can't assume they all still run.

Before making the change, confirm that each check the Sign in with Claude beta requires still happens somewhere. On the callback, those are `state`, `iss` and `error`, in that order. On the ID token (the signed JWT that the token endpoint returns), they are the signature, `iss`, `aud`, `exp` and `nonce`.